**Q: Our gateway deployment still lists `https://identity.anthropic.com/claude-tag` as an issuer. A colleague says that one is retired and should come out. Is she right?**

She is. Claude Tag tokens used to come from `https://identity.anthropic.com/claude-tag`, and that issuer is now retired: its discovery document and signing keys are no longer published. Tokens from the current issuer are not affected by the retirement.

If you run the Claude Tag custom gateway sample (anthropics/claude-tag-wif-gateway-sample) and added the retired issuer to either `CLAUDE_TAG_ISSUERS` or `CLAUDE_TAG_ISSUER`, the environment variables that set which issuers are accepted, remove it and restart the gateway. The sample's default accepted issuer is `https://identity.anthropic.com/agents`.